**Q: I'm about to call the Claude API endpoint that updates a federation rule. What do I get back if it works?**

A successful call to `POST /v1/organizations/federation_rules/{federation_rule_id}` returns HTTP 200, and the body is a JSON `FederationRule` object. A federation rule is an authorization rule that binds an external OIDC identity to Anthropic. The request needs an OAuth access token with the `org:admin` scope, obtained from `ant auth login --scope org:admin` or from a workload identity federation rule. Admin API keys are not accepted.

```bash
curl https://api.anthropic.com/v1/organizations/federation_rules/$FEDERATION_RULE_ID \
    -H 'Content-Type: application/json' \
    -H 'anthropic-version: 2026-10-21' \
    -H "Authorization: Bearer $ANTHROPIC_API_KEY" \
    -d '{}'
```

An archived rule does not produce a 200. Updating one returns 400, and you have to create a new rule instead.